Token expiration, refresh logic and credential rotation all have to be handled when integrating an authenticated API, and working them out can mean reading pages of vendor documentation. Concrete implementation guidance on all three is available without that reading, Anthropic says in its October 27, 2025 article "How to integrate APIs seamlessly," when the developer pastes the API documentation into Claude.ai and asks specific questions about authentication.